**`left_mouse_down`, `left_mouse_up` and `left_click_drag`**

`left_mouse_down` presses and holds the left mouse button at the current cursor position. `left_mouse_up` releases the left mouse button. `left_click_drag` clicks and drags the cursor from `start_coordinate` to `coordinate`. All three are actions of the computer toolset in the Claude beta Messages API, each with its own input type:

```
left_mouse_down   BetaComputerLeftMouseDownInput
left_mouse_up     BetaComputerLeftMouseUpInput
left_click_drag   BetaComputerLeftClickDragInput
```